The Enterprise Admin Console can't require developers to sign in to the organization from Claude Code. Sign-in is each developer's choice, and console settings of a Claude Desktop third-party (3P) organization aren't applied in the terminal or in VS Code when a developer skips it or signs in with other credentials. A small managed settings file deployed to the developer's computer can require the sign-in. That file has a cost: it also stops Claude Desktop from working on the same computer.